**What's the difference between `BetaSkill` and `BetaContainerSkill` in the Anthropic SDK types? They sound like the same thing to me.**

In newer SDK releases (Python SDK 1.2.0, TypeScript SDK 0.122.0 and later, for example) they describe different objects. `BetaContainerSkill` belongs to the beta Messages types and is the reference to an Agent Skill inside a request's `container`, with the fields `type`, `skill_id` and `version`:

```python
{"type": "anthropic", "skill_id": "xlsx", "version": "latest"}
```

`BetaSkill` names the Skill resource from the Claude Skills API. The pair mirrors `ContainerSkill` and `Skill` in the non-beta types.

Older code can mislead you here, because earlier releases called the container reference `BetaSkill`. It was renamed to `BetaContainerSkill` with its fields unchanged, so update those annotations when you upgrade.